**Q: So our Go app has OpenTelemetry set up globally and that's great for most of our Claude calls, but there's one background job whose calls we just don't want traced. Do I have to tear down the whole tracing setup for that?**

No. The Anthropic Go SDK lets you switch OpenTelemetry off for an individual client with `option.WithoutOpenTelemetry()`. Create a second client with that option and give it to the background job:

```go
client := anthropic.NewClient()
quietClient := anthropic.NewClient(option.WithoutOpenTelemetry())
```

The option applies to the client it is passed to, here `quietClient`. The rest of your code can keep using `client` together with the tracer provider you registered through `otel.SetTracerProvider`.